**Worked example: preparing a YouTube video with vidIQ in Claude**

Suppose a creator runs a cooking channel on YouTube, has added vidIQ to Claude from the Claude marketplace, and wants help with the next video. Each stage below rests on a capability that the vidIQ listing names.

**Stage 1: review the channel.** The listing says that Claude can analyze connected channels with YouTube Analytics, so this stage depends on the cooking channel being connected. Channel-related tools in the listing include `vidiq_user_channels`, `vidiq_channel_analytics`, `vidiq_channel_performance_trends`, `vidiq_subscriber_insights`, `vidiq_channel_stats` and `vidiq_channel_videos`.

**Stage 2: look at competitors.** The creator asks Claude to research other cooking channels and to keep a watchlist of them, since managing competitor watchlists is among the connector's stated functions. The remaining channel-related tool names are `vidiq_channel_search`, `vidiq_similar_channels` and `vidiq_get_channels_by_ids`.

**Stage 3: write.** Titles and scripts are two of the things that the listing says Claude can generate. The creator requests a script for the episode and several candidate titles.

**Stage 4: assemble the media.** For footage to cut in between the main shots, known as B-roll, Claude can find stock material. According to the listing, it can also compose and edit media, render motion graphics and generate clips.

**Stage 5: respond to viewers.** Once comments arrive, the creator asks for replies. The listing describes this output as comment-reply drafts.